**I have a pile of product photos and want the label numbers as clean data instead of a paragraph of text. Can Claude do that?**

Yes. With the Claude API you can pair vision, meaning Claude's ability to read an image in a message, with tool use, where you describe a tool and Claude responds by calling it with structured arguments. Together they let you pull structured data out of a picture.

The Claude Cookbook has a worked Python example called "Using vision with tools," published on May 15, 2024. It hands Claude a photo of a nutrition label plus a custom tool named `print_nutrition_info`, and Claude fills in calories, total fat, cholesterol, total carbs and protein as the tool's inputs. Your code then gets named fields rather than prose it would have to pick apart.